To work out whether a span from a Claude API call is eligible for zero data retention (ZDR), look at the feature that produced it, because the span has the same eligibility. Delivered data is no longer with Anthropic: it is governed by the retention and access controls of the service you selected. Spans from the SDK go straight from your environment to your exporter. These rules describe OpenTelemetry export on `/v1/messages`, which is not HIPAA eligible, though exporting metadata is open to HIPAA organizations.